Workload Identity Federation is the authentication method to use when the Anthropic CLI (`ant`) runs in a non-interactive workload, such as a CI job, a server or a container. It takes the place of `ant auth login` in those settings. That command performs an interactive OAuth sign-in and is meant for development on your own machine.